**My supervisor wants me to help manage Claude for Government across all our organizations. Who do I go to for that level of access?**

Ask one of your agency's existing tenant administrators. Tenant administrators are the people who manage the overall Claude for Government deployment, and they are the only ones who can open the tenant admin portal. An existing tenant administrator adds you on the portal's **Admins** page, which holds the list of everyone with tenant-level access. A role inside an organization won't get you there, because the tenant administrator list is kept separately from organization roles. Once you are on that list, you can open the tenant admin portal yourself.